Claude's Text Editor Tool is a good base for AI-powered development tools that resemble modern code editors with integrated AI features. In such a product, the user asks for a code change and it is implemented directly in the file system. Claude requests the views, replacements, insertions and new files, and the product's own code carries them out, because only the tool's JSON schema is built into Claude.